**Q: Which ethics authorities does the legal-clinic setup point to on telling clients about AI use?**

Anthropic's `legal-clinic` plugin (anthropics/claude-for-legal) addresses this in its `cold-start-interview` skill, under client consent and disclosure practices for AI-assisted work. The clinic is directed to review:

- ABA Formal Opinion 512 (2024)
- its state bar's AI guidance, if there is any
- Model Rule of Professional Conduct 1.1 (competence)
- Model Rule 1.4 (communication)
- Model Rule 1.6 (confidentiality)
- Model Rule 5.3 (supervision of nonlawyer assistance)

After that review, the clinic decides whether and how it discloses AI use to clients and documents the practice. This is one of four preconditions to be confirmed before any student uses the plugin on a real client matter.